An `event_start` event has two `type` fields at different levels. In Claude Managed Agents event deltas (beta), which preview events still being generated, the outer field identifies the announcement itself, and the one nested in `event` names what is coming, next to its `id`:

```json
{
  "type": "event_start",
  "event": {
    "type": "agent.message",
    "id": "sevt_01abc..."
  }
}
```

One connection never emits more than one `event_start` for the same `event_id`.